A consultant is writing a monthly cost review for a furniture maker and needs to know which fields of a profit-and-loss response are safe to read and which should be ignored.

Anthropic's Small Business plugin sets this out in its QuickBooks report traps file. For the QuickBooks profit-and-loss report, skills are told to:

- take income, expenses and COGS (cost of goods sold) from the report rows, or from `monthlyBreakdown`, which is also correct;
- read only `netIncome` and `totalIncome` from the top-level summary;
- treat `totalExpenses`, `grossProfit` and `grossProfitMargin` on the summary as unset.

The reason is that the summary disagrees with the report's own rows. In the file's example it gave `totalExpenses: 0` and `grossProfitMargin: 100` although the rows totalled USD 984,590.63 of expenses. A skill reading those fields would report a business with no costs.